**"Publishing" setting for skills and plugins**

"Publishing" is a setting on the "Policy" tab of Organization settings > Plugins & skills in Claude, for Team and Enterprise organizations. It governs how users submit a skill or plugin they have built to the organization's library, where everyone can use it. The setting has three options: "Requires review", "Open" and "Off".